Staff at a ski-rental shop scan a boot size, and a Claude API assistant checks three storage racks in turn. The checks need no reasoning, but staff dislike a blank screen while they run. The developer is choosing between two thinking types that skip reasoning.

| Thinking type | Before the first tool call | After a tool result |
| --- | --- | --- |
| `"between_tools"` | No reasoning | No reasoning, and progress updates come back with text |
| `"disabled"` | None | None |

Neither type produces reasoning at either point in the tool loop. The difference lies in what else is returned: `"between_tools"` brings back progress updates with text after a tool result, which the screen can display, while `"disabled"` returns no thinking at all. For this shop, `"between_tools"` fits. The setting should be chosen before the turn begins, because a turn runs with one `thinking` setting.